Widening the group of people who can make videos matters more to Descript's team than efficiency gains for power users. A teacher with no time to learn complex non-linear editing (NLE) software stands to gain more than a professional turning out five videos a week, though the professional might become much more efficient. So does a small business owner who is short on time. That view of Underlord, Descript's Claude-powered editing agent, comes from Rachel Bloch Mellon, the company's Head of AI Engineering.